**Q: I'm new to building MCP servers. When a resource is missing I return the error code and a message. Should I also tell the client which resource I couldn't find, and where would that go?**

Yes, put it in the error's `data` field under the key `uri`. The Model Context Protocol proposal SEP-2164 (created 2026-01-28, status Final) says `data` SHOULD carry the URI that was not found:

```json
"error": {
  "code": -32602,
  "message": "Resource not found",
  "data": { "uri": "file:///nonexistent.txt" }
}
```

Note the difference in strength. Returning code `-32602` (Invalid Params) is a MUST in SEP-2164, while including the `uri` is a SHOULD. Since a Final SEP is a historical record, confirm the present wording in the current MCP specification.